**Q: I keep reading about prompt chains in the abstract. What does a concrete one look like from start to finish?**

The Claude Cookbook's December 2024 "Basic workflows" notebook has a four-step Python example, in which each prompt's output feeds the next:

```python
formatted_result = chain(report, data_processing_steps)
```

`report` is a plain-text Q3 performance summary, and `data_processing_steps` holds four prompts:

1. Extract the numbers and their metrics as 'value: metric' lines.
2. Convert values to percentages where possible.
3. Sort the lines by numerical value, descending.
4. Produce a markdown table with Metric and Value columns.

All four prompts include a brief sample of the wanted format, such as `45%: revenue growth`. In the notebook's run, the table's first row was Customer Satisfaction at 92%. The `chain` function is sample code, not production code.